# Incident review: a plugin disappeared during a content scan

**Setting.** In this example, a Claude Enterprise organization distributes an organization-owned plugin (a package that extends Claude for members). Content scanning, an organization setting in claude.ai, was on. With it on, newly stored versions are scanned, apart from some that claude.ai exempts, and each result appears in the version's `content_scan`. Organizations that use customer-managed encryption keys or zero data retention are not offered scanning.

**What happened.** A build job uploaded a version through the Plugins API with `POST /v1/organizations/plugins/{plugin_id}/versions`. The plugin was unpinned, so the upload became the served version, the one members receive. Members reported that the plugin was gone.

**Cause.** An API upload never waits for its scan, which runs in the background. While `status` read `processing`, the plugin was withheld, and the platform does not fall back to an earlier version. Access returned when `content_scan` read `completed` with `assessment` `pass`; `warn` would have had the same effect.

**Fix.** The team pinned the plugin by choosing its current version with `POST /v1/organizations/plugins/{plugin_id}`, which set `served_version_pinned` to `true`. Versions from the API or from a Git synchronization now advance `latest_version_id` and stay unserved until someone chooses them. The job uploads, tests, and promotes afterward. Promoting too early is rejected: a request to serve a `processing` version returns `409 scan_pending`. A version whose scan is `completed` with `pass` or `warn`, or `null` (never scanned), is accepted.

**Accepted cost.** The plugin can never be unpinned. The pin can still be set again, on the same version or another, by an API request, by an administrator choosing a version in claude.ai, or by a member's or administrator's publish that goes through.